**What the Test users list controls before launch**

**Test users** decides who can link a Claude Platform OAuth app (beta) that isn't live yet. A person absent from the list can't link it, and when they click the button that returns to the app, the redirect URI receives `error=access_denied` with the app's `state` value. The developer has two remedies: add that person as a test user, or publish the app.